Launching sign-up from your connector (Signing in with Claude beta), which offers **Continue with Claude** to people adding your connector, follows a fixed order:

1. Set it up and check the result on your test server.
2. Deploy to the authorization server that your listing uses, then test on the connector's claude.ai test page.
3. Request Anthropic's review.

For the test page and the review request, work in the OAuth app that your live server uses, not your test app.